**Reading a `cache_creation_input_tokens` spike**

`cache_creation_input_tokens`, found in the `usage` block of a Claude API response, counts input tokens written to the prompt cache. In an agent loop with thinking enabled, a jump in this number on turns where a plain user message follows tool use matches a known model behavior. Claude Opus models before 4.5, Sonnet models before 4.6 and Haiku models through 4.5 strip previously cached thinking blocks on such a turn. The messages that follow the first stripped block leave the cache, which is what the spike reflects.